**`/auto-mode-setup` and repeated denials**

`/auto-mode-setup` is a Claude Code command that drafts `autoMode.environment` entries for you. Those entries tell the auto mode classifier, which judges tool calls without routine prompts, which destinations to trust. The command is one of two fixes when the same destination is denied over and over, a pattern that usually means the classifier is missing context. The other fix is to add that destination to `autoMode.environment` yourself.